`predefined_agents` is not combined with its stored value during a Claude Managed Agents (beta) update. Although `agents.update()` merges a `multiagent_20261001` block into a stored block of the same type, a list sent under this key takes the place of the old list, so entries left out are gone. Whole replacement also applies to a member, such as `workflows`, that arrives with a `type` other than the stored one, for example `enabled` where `disabled` was stored. Such a member should be sent together with its `inline_agents` and `predefined_agents`.